**What can each role actually do on a self-hosted Claude Managed Agents server?**

*I'm deciding who gets `admin`, `developer`, or `user` under single sign-on. Can developers create environments?*

They can't. Creating, changing, and deleting environments, and creating their keys, belongs to the `admin` role and to the server API key, the shared key that serves as an administrator credential. A `developer` or `user` can list environments, read them, and run sessions in them.

For agents, skills, sessions, vaults, and memory stores, the dividing line is who created the resource. An `admin` or the server API key sees and changes all of them, whoever made them. A caller with `developer` or `user` is limited to seeing and changing what that same caller created, and those two roles have identical access to these resources.